Planning which parts of self-hosted Claude Managed Agents live inside a Kubernetes cluster comes down to one split. Everything except the PostgreSQL database can run on the cluster, and the database remains outside both Helm releases. The in-cluster part is divided between two namespaces: the namespace `cma-server` holds what the `cma-server` chart installs, and the namespace `cma` holds what the `cma-sandboxes` chart installs. You get both charts by extracting the release archive.